The MCP host check that Claude Managed Agents (beta) applies to `limited` cloud environments looks further than the session's own agent. While `allow_mcp_servers` is `false`, it also covers any agent that the session's agent can delegate to. If such an agent declares an MCP server whose host is absent from `allowed_hosts`, creating the session returns a 400 error. Listing that host, or setting `allow_mcp_servers` to `true`, clears the error.